**Ready-made close procedures without writing instructions first**

A finance team that wants Claude to have a method for reconciliation, journal entries, or variance analysis, but has not yet written its own instructions, can start from prepared procedures. These come packaged as skills (one written procedure per task) in the Finance plugin, which also covers other close tasks. Add the plugin once, and then any chat can run a skill when you enter `/` and its name. If your team works differently from the supplied method, the plugin can be customized to follow your process.